**Controlling where Claude Code can write files**

To allow, deny or require approval for file writes in one folder, the natural first attempt is `Write(docs/**)`. Claude Code accepts that rule but doesn't match edits against it, and the same holds for a path attached to `NotebookEdit` or to the legacy `MultiEdit`. The working form keeps the path and changes the tool name to `Edit`, which gives `Edit(docs/**)`:

```json
{
  "permissions": {
    "allow": [
      "Edit(docs/**)"
    ]
  }
}
```